To move its map-tile processing agent onto in-house machines, a drone-surveying company's developer copies the old sandbox definition, host rules and install list included, and wonders which parts carry over.

Neither part does. In Claude Managed Agents (beta), an environment of `type: "self_hosted"` takes a bare `config`, because `networking` and `packages` do not apply to that environment type. The request to `POST /v1/environments` (CreateEnvironment) passes only this as `config`:

```json
{"type": "self_hosted"}
```

The request needs the `anthropic-beta: managed-agents-2026-04-01` header, which `client.beta.environments.create` in the Python and TypeScript SDKs adds automatically.

One consequence deserves a check during the move: a self-hosted environment does not limit `web_search` or `web_fetch`. Those tools can still be turned off with `enabled: false`, or restricted with `allowed_domains` / `blocked_domains`, in the agent toolset.